**The replayed assistant turn**

The replayed assistant turn is the paused response's content, sent back as part of the full conversation history when a client resumes code in programmatic tool calling on the Claude API (code execution tool `code_execution_20260120` or later). It includes the `server_tool_use` block named `code_execution` and the `tool_use` block whose `caller` points at it. In Python SDK form:

```python
{"type": "server_tool_use", "id": "srvtoolu_abc123",
 "name": "code_execution", "input": {"code": "..."}},
{"type": "tool_use", "id": "toolu_def456", "name": "query_database",
 "input": {"sql": "<sql>"},
 "caller": {"type": "code_execution_20260120", "tool_id": "srvtoolu_abc123"}},
```

The user message with the client's result follows this turn.